Keeping one client's files away from work done for another is the purpose that the commercial-legal plugin's matter-workspace skill (anthropics/claude-for-legal) gives for one setting. Under the skill's rule, any skill active in matter A must not read anything in `matters/B/`, whichever other matter B is, for as long as the setting is `off`. That is also its default state. The setting lives in the practice-level CLAUDE.md, the plugin's practice profile, as the `Cross-matter context:` flag.